Persistent kernels were a feature of the Claude Science desktop app, which has closed. The equivalent behavior in Claude Science in Claude is that your data stays loaded between steps. One limit applies in the cloud, where the data may be cleared when a chat is idle. Use your own computer or cluster if you need it kept loaded longer.